**Review notes: operations runbook for a Docker Compose MCP tunnel (Claude Enterprise)**

The install under review uses the **Setup token** certificate option, in which the stack's setup component creates the CA and the proxy's server certificate. The token is used with the tunnel certificate API, which is in beta. The draft runbook proposes a monthly renewal job, keeps the setup token active "for renewals", and takes one backup at install time.

**Renewal frequency.** Change monthly to daily. The server certificate is valid for 90 days, and this command replaces it once 30 days or less are left:

```bash
cd /path/to/mcp-tunnel && docker compose run --rm -T setup renew-cert --output=dir:/data --renew-before=720h
```

Substitute the real deployment path and run it once by hand first. A fresh install should log `server certificate not yet due for renewal; skipping`. Then schedule it, with cron for instance, under a user who has access to Docker, and add an alert on failure, which the draft lacks. Only deployments that bring their own server certificate may omit this job, so it is required here.

**The setup token.** Renewals don't use it, and neither does the running stack. Leaving it active means that its holder can add or revoke a CA on the tunnel until it expires. Have an Owner revoke it now, since setup has already passed.

**Backups.** With this option, `data/` holds three secrets: the TLS key, the connect token and the CA key. A single backup goes stale, so the runbook should renew the encrypted backup after every new CA or token. It should also state which file-permission and encryption-at-rest controls cover the directory. The Docker access that the renewal job's user needs should be treated as root access.